A product designer is discussing a redesign with Claude when she remembers that her team diagrammed customer complaints some time ago. The diagram is somewhere in her MindMeister workspace, but she cannot recall its title and does not want to retype its branches into the chat.

Searching and summarizing existing mind maps is one of the listed abilities of the MindMeister MCP server, which connects a MindMeister workspace to an AI assistant and is offered as a plugin in the Claude marketplace. Once the assistant is authorized, it can search her existing maps and summarize them. MindMeister states the purpose as letting users "bring map insight into any conversation." In practice she asks the assistant to look for the map about complaints and summarize it, and the map's content then becomes part of the redesign discussion she was already having.